Switching off telemetry or nonessential traffic in Claude Code does not stop Claude from following a background command's output line by line, as long as the installed version is 2.1.310 or later. From that version on, the Monitor tool, which supplies that output, functions under either setting. Anthropic's changelog says the same holds for plugin monitors.